**What comes back when I fetch a tunnel certificate?**

Before I write a parser for the Admin API's MCP tunnel certificate lookup, what does the response look like?

**Answer:** The Claude Admin API's Get Tunnel Certificate endpoint returns a `BetaOrganizationTunnelCertificate` object. An example 200 response has seven fields: `id`, `archived_at`, `created_at`, `expires_at`, `fingerprint`, `tunnel_id` and `type`.

```json
{
  "id": "tcrt_01JmWq4ZxnBvR7tKpY2sLdH9",
  "archived_at": "2024-11-01T23:59:27.427722Z",
  "created_at": "2024-10-30T23:58:27.427722Z",
  "expires_at": "2024-10-30T23:58:27.427722Z",
  "fingerprint": "9f86d081884c7d659a2feaa0c55ad015a3bf4f1b2b0b822cd15d6c15b0f00a08",
  "tunnel_id": "tnl_01Hx9Kp2RtQvMn3sWbYdLcF8",
  "type": "tunnel_certificate"
}
```

The endpoint is deprecated and will be removed after a migration window, so new integrations should use `/v1/tunnels` on the Claude API.